**Q: We start tickets on Claude Haiku 5.5 and escalate hard ones to Claude Opus 5.6. Does the escalated model see what the first one reasoned? What if we start on a Fable model?**

With Claude Haiku 5.5, yes. When a Messages API conversation switches to Claude Opus 5.6, reasoning carries over from Claude Opus 5.5, Claude Sonnet 5.6, Claude Haiku 5.5, and earlier models in those three classes.

The rule is narrower for Claude Fable and Claude Mythos models. Reasoning carries over only from Claude Fable 5.2 and Claude Mythos 5.2, not from other versions. In every case, send the full history, thinking blocks included. The API drops any thinking block that Claude Opus 5.6 can't read and doesn't charge for it.